**Q: I've already got a worktree for this repo. Can Claude Code move into it? And do agent worktrees pile up forever after I squash-merge their PRs?**

Both points were addressed in Claude Code 2.1.105. The `EnterWorktree` tool gained a `path` parameter, which lets it switch into an existing worktree of the current repository. Note the scope: the worktree has to belong to the repository you are currently in.

On cleanup, the same release improved how stale agent worktrees are handled. A worktree whose pull request was squash-merged is now removed, whereas earlier versions kept such worktrees indefinitely.